**Writing a request in everyday English**

Someone who wants an AI assistant to summarize meeting notes or draft an email may wonder how the request should be phrased. With Anthropic's Claude, English sentences do the job, since conversation is the way Claude is accustomed to communicating. The user can write the instruction as they would say it to a person, spelling out the task in detail. More material on effective prompt design is available in the Claude API Docs.